A summarization worker streams Messages responses from the Claude API, counts tokens, and uses the Models endpoint. It never manages Files, Skills, or any other resource. Its Workload Identity Federation rule, which turns the worker's identity provider JWT into an access token, does not need `workspace:developer`. A scope limited to inference endpoints covers those calls in the rule's workspace, plus the OpenAI-compatible chat endpoint. Set the rule's `oauth_scope` to `workspace:inference`.